# Maintaining Claude Duet for Mac: location, updates, and removal

**Where the app lives.** The normal installation of Claude Duet for Mac is to open the downloaded file, drag Claude Duet to Applications, launch it from there, and sign in. A copy that runs from the download can't update itself and asks to be moved. The fix is to click "Quit and show in Finder," drag the app to Applications, and reopen it. When that drag brings up a request for an administrator's password, the home folder is the alternative destination.

**How updates arrive.** The app downloads updates by itself and usually installs them when the user quits. Choosing Claude Duet > Check for Updates checks right away. A Mac account that isn't an administrator, with the app in Applications, takes these steps:

1. Click "Install Update" when asked.
2. Enter an administrator's password.
3. Click "Install and Relaunch" if asked.

An alert reading "Can't update on this Mac" contains a message to follow. Where the organization manages updates, the user asks their admin.

**How to remove it.** Log out of each account, quit the app, and move it from Applications to the Trash. Chats stay in the Claude account.

**Signing in after a reinstall.** Sign in with Apple isn't offered in the Mac app, so an account made with Apple signs in with the email address shown in its Claude account settings. Email is also the fallback if Google blocks sign-in with a work account.